The headline number is the largest text on a KPI card: 28px at font-weight 700, under the class `.kpi-value`. The other two text elements are both 13px. One is the caption, `.kpi-label`, set in uppercase with 0.5px letter spacing and colored with `--text-secondary`. The other is the change figure, `.kpi-change`, at font-weight 500. These type settings are defined in the `/build-dashboard` skill, which Anthropic includes in its Data Analyst plugin.

```css
.kpi-value {
    font-size: 28px;
    font-weight: 700;
    color: var(--text-primary);
    margin-bottom: 4px;
}
```